# Worked example: configuring Macs in a third-party Claude Desktop deployment

An administrator manages Macs running Claude Desktop v3.6556.1 (2026-10-22) in a third-party deployment. The IT team installs new versions itself and has `disableAutoUpdates` set. Three requests arrive.

**Request 1: people keep old versions open for days after an install.** This release added a "Relaunch to update" notice for devices with `disableAutoUpdates`, shown on macOS, Linux and Windows (MSIX installs) when a newer version lands while the app is open. The administrator wants a deadline too, so she sets `installedUpdateEnforcementEnabled` to `true` and `installedUpdateEnforcementHours` to 24. Claude then restarts into the installed version after 24 hours. The allowed range is 1 to 72; omitting the hours would have meant 72, followed by a restart once idle. She notes for the Windows team that an MSIX install may remain closed until someone reopens it.

**Request 2: the team doesn't use screenshots and wants the Screen Recording request gone.** She sets `quickEntryScreenshotsEnabled`, a macOS key added in this release, to `false`. Screenshots and that request are now off in Quick Entry and in @-mentions of an app's window. She leaves the companion key, `quickEntryFileSharingEnabled`, alone, since `false` there would stop people attaching the file open in another app and would remove the Accessibility request.

**Request 3: several laptops are nearly full.** She points people to Settings > This computer > System, where v3.6556.1 added Storage for third-party deployments. It shows the space Claude uses, deletes inactive chats and Cowork tasks, and cleans up inactive Code sessions. The low-disk-space warning opens it, and so does `/storage` in Chat, Cowork or Code. Other deployments had gained Storage two days earlier, in v3.1623.0 (2026-10-20), covering inactive Cowork tasks and Code sessions.